**Why a manifest's auto-open setting may stop applying**

Lists of turned-off features in Claude for M365 replace the manifest's list rather than adding to it. When a bootstrap endpoint or an organization's own Entra claims supply `disabled_features`, the manifest's version is dropped. The same happens for members who sign in to the organization once an admin turns off a feature in the Enterprise Admin Console. This matters for the slug that turns off auto-open by default: repeat it in each bootstrap or claims list, and note that the console cannot set it, so those members lose it. That slug is `auto_open.default_on`.